**The `plugins` key in a `claude plugin eval` case**

The `plugins` key tells Claude Code's `claude plugin eval` where a case's plugin is, as a path from the case directory to the plugin directory:

```yaml
plugins: ["../.."]
```

Add it when no plugin was found for the case. The usual signs are a summary without the `W/OUT` column, which covers the no-plugin baseline runs, or a case failing with "ablation requested but no plugin resolved". One exception needs no fix: cases that resume a transcript through `context.history_file` run a single arm by default, so a suite made entirely of them is expected to lack the column.